# Briefing: Registration in Zoom Webinars Embedded with the Meeting SDK

**Why registration comes up.** The Zoom plugin in Anthropic's knowledge-work-plugins repository includes a Meeting SDK webinars reference, and it lists registration as common for webinars but only optional for meetings. The other differences it names concern how the audience takes part. Webinar attendees are view-only, with no video of their own, and they raise a hand to be unmuted. Webinars also have Q&A and a practice session, two features that meetings lack.

**Where the token comes from.** If a webinar requires registration, the app registers the attendee through Zoom's API before joining. It sends a POST request to `https://api.zoom.us/v2/webinars/${webinarId}/registrants`, authorized with a Bearer access token, with a body containing `email`, `first_name` and `last_name`. The value at `response.data.registrant_id` becomes the registrant token.

**Where the token goes on the web.** The Web SDK accepts it as the `tk` parameter of `client.join()`:

```javascript
await client.join({
  // ... other params
  tk: registrantToken,
});
```

**Where it goes on iOS.** The token is assigned to `webinarToken` on a `ZoomSDKJoinWebinarParam` when the attendee is registered. That object also takes `webinarNumber`, `userName`, `userEmail` and `webinarPassword`, and it is handed to `meetingService.joinWebinar(with:)`.

**How Android joins.** Android webinars go through the same join API as meetings. The plugin's example fills a `JoinMeetingParams` with `meetingNo` set to the webinar ID, plus `displayName` and `password`, and then calls:

```kotlin
meetingService.joinMeetingWithParams(context, joinParams, JoinMeetingOptions())
```